**Q: Exact shell command to roll files back to an Agent SDK checkpoint?**

With Claude Code installed so that the `claude` executable is available, run:

```bash
CLAUDE_CODE_ENABLE_SDK_FILE_CHECKPOINTING=true claude -p --resume <session-id> --rewind-files <checkpoint-uuid>
```

Substitute two values captured from your Claude Agent SDK run. `<session-id>` identifies the session to resume. `<checkpoint-uuid>` is the restore point: the UUID of the user message for a prompt that started a turn. Keep the environment variable at the front, because `claude -p` run directly needs it to enable file checkpointing. The `--rewind-files` flag is accepted even though `claude --help` doesn't list it.